**Request rewriting with `network.filterRequest` in srt**

`network.filterRequest` is a callback that library consumers of the Anthropic Sandbox Runtime (srt) set to decide on proxied requests. Its allow decision can also carry header edits, through `removeHeaders` and `setHeaders`, and an `onResponse` observer. Its deny decision can choose the HTTP status, which is 403 by default. srt reads the request-rewriting options when the proxy starts, so calling `updateConfig` afterwards does not change them.